**Decision guide: do you need a compartment ID, and where do you get it?**

A compartment ID is the value that an AWS KMS key policy uses to name a Claude workspace when a customer-managed encryption key (CMEK) is limited to certain workspaces. The questions below settle whether you need one and which place to read it from.

*Should all workspaces be able to use the key?* If so, the key policy from CMEK setup already permits that, and the workspace condition is optional. Add the condition when you want unlisted workspaces to be unable to use the key.

*Are you working by hand in the Claude Console?* The ID is on the Data retention page at https://platform.claude.com/data-controls/retention. Choose the workspace from the dropdown menu at the top of the page. The **Compartment ID** appears under **Encryption key**.

*Are you working through the API?* Call the Get Workspace endpoint and read the `compartment_id` field of the response.

*Is the organization on Claude Enterprise?* Such an organization has a single compartment ID. In claude.ai, go to **Organization settings**, open the Data and privacy page (https://claude.ai/admin-settings/data-privacy-controls), find your key in the **Encryption keys** section, and copy the ID from it.

Whichever route you take, the value goes into the `kms:EncryptionContext:anthropic:compartment_uuid` array of the `AllowAnthropicCMEKCrypto` statement in the key policy.